**Q: How does the Corp Dev tear sheet from the S&P Global plugin show a target's debt load?**

It uses a compact Capital Structure sub-table placed below the financial summary. In the Corporate Development (Corp Dev) tear sheet of S&P Global's tear-sheet skill, that table has four rows: Total Debt, Cash & Equivalents, Net Debt, and Net Debt / EBITDA. The values come from balance sheet data already retrieved. Below the table, Claude adds one sentence interpreting leverage for an acquisition. The skill's example reads: "Net debt of $X represents Y.Yx EBITDA leverage, which is manageable for an investment-grade acquirer but would compound leverage in an LBO scenario." LBO means leveraged buyout.